Illinois AIVIA, the Colorado AI Act's deployer obligations, and BIPA implications of any biometric component can all go unnoticed when a hiring system is deployed in Illinois and Colorado but checked only against a saved list containing the EU AI Act, GDPR and NYC Local Law 144. Nothing flags the gap, since that list has no Illinois or Colorado entry. The scenario is described as a common failure mode of a stale regulatory footprint in `aia-generation`, the AI impact assessment skill in Anthropic's claude-for-legal repository.